**Debugging a failed plugin request in a Claude Enterprise pipeline**

When a release script calls the Claude Enterprise Plugins API and the plugin cannot be resolved, read the status before changing anything. With `404`, the format was accepted, but your organization's inventory contains no plugin under that identifier, so compare it with a fresh list of plugins. With `400`, the string does not begin with `plugin_`, as happens if the script sends a bare plugin name. Both responses concern the `plugin_id` parameter, whose valid form looks like `plugin_01Hq3vX8kZcN2mB7pR4tY9wL`.